In a customer-support inbox, Claude drafts replies to tickets. The developer wants to store each draft together with a header from the HTTP response, yet awaiting `client.messages.create()` yields the parsed message.

With the Anthropic TypeScript SDK, one call can supply both. Most SDK methods return a promise called an `APIPromise`, and calling `.withResponse()` on it returns the raw `Response` along with the parsed data:

```typescript
const { data: message, response: raw } = await client.messages
  .create({
    max_tokens: 1024,
    messages: [{ role: "user", content: "Draft a reply to this ticket." }],
    model: "claude-opus-5-6"
  })
  .withResponse();
console.log(raw.headers.get("X-My-Header"));
console.log(message.content);
```

Before it returns, `.withResponse()` reads and parses the body, so `message.content` is ready to store. Two cases differ. For a request with `stream: true` or for a file download, the body is left alone, and `data` is the unread stream or `Response`.